Noor has inherited a vaguely named Claude Code shortcut from a departed colleague at her research lab. It reviews code, fixes bugs and writes documentation all at once, and nobody remembers what to type after it. She wants a checklist for rewriting it.

The command-development skill in Anthropic's plugin-dev plugin lists five design practices for slash commands, the Markdown prompt files that Claude Code runs:

1. Single responsibility: one command does one task.
2. Clear descriptions: they are self-explanatory in `/help`.
3. Explicit dependencies: use the `allowed-tools` frontmatter field, which specifies the tools a command can use, when needed.
4. Documented arguments: always provide `argument-hint`, the field that lists expected arguments for autocomplete.
5. Consistent naming: use a verb-noun pattern such as review-pr or fix-issue.

Following the list, Noor splits the file into three commands, each with its own verb-noun name, description and hint.